Deleting the stored credentials closes out the removal of a Claude Enterprise MCP tunnel, after the tunnel has been archived. Its purpose is to stop a new install from using the same certificate authority (CA) again. Perform it on every install, with that install's cluster context, name and directory. Any backup of these credentials is deleted when no install uses the CA.